An IT manager at a school district, Gerald, is setting up a helpdesk bot that every staff member should be able to reach in Zoom chat. Partway through creating the app he is asked how it will be managed, and he is unsure which option fits.

The Team Chat setup guide in the Zoom plugin of Anthropic's knowledge-work-plugins repository describes two app management types, chosen on the app's **Basic Info** page. **Admin-managed** suits company-wide bots, notifications and helpdesk use. **User-managed** suits personal bots and individual user tools, meaning user-specific apps.

For most chatbots the guide recommends Admin-managed. Gerald's bot is a helpdesk serving the whole organization, which is exactly that use case, so he selects Admin-managed. A teacher building a bot only for personal use would match User-managed.